**Network controls and the exit they leave open**

Two Claude Managed Agents (beta) controls, limited networking and the `web_fetch` domain list, address data leaving through an open network. A typical case is a `bash` command that posts a file to an outside host. The controls do not reach everything: data the agent is allowed to read can still appear in the agent's own reply or in tool output. For that reason, keep out of the sandbox any data that must never leave it.